Message framing in the stdio transport of the Model Context Protocol (MCP), specification version 2026-07-28, is newline-delimited. Every message is exactly one JSON-RPC request, one notification, or one response, and a newline marks where it ends, so each line carries one message. A message MUST NOT contain embedded newlines, which rules out JSON that is spread across several lines.